Stopwatch timings from Luis's laptop don't line up with the seconds published in a cookbook's data files, and the mobile developer wonders what those published seconds measure.

In `sweep.jsonl` and `baseline.jsonl`, two files of the Claude Cookbooks latency optimization results, the seconds do not come from a client's clock. `secs` and `call_secs` start from the service's own timing of each request. A step that only the cookbook authors' test harness adds is subtracted, and a fixed 0.13 seconds per call is added to stand for the network.

`call_first_token_secs`, the first-token seconds of each model call, is also the service's own timing. It is the service's time to its first generated token, with thinking included, plus the same fixed 0.13 seconds.

So when Luis compares his numbers, the network share in these two files is a fixed allowance per call, while his laptop records real network time.